Running analyses and skills in a chat depends on Claude being allowed to run code, so Claude Science, the research plugins and viewers in Claude, can do neither when that ability is missing. The setting that grants it goes by one of two names depending on the account: **Create and edit files**, or in some accounts **Code execution and file creation**. A user setting up Claude Science should check this setting before starting an analysis.